A team that hopes to switch the feature on next week should know that the review of its application may run for several weeks. The company also has to be an established organization, verifiable by Anthropic through public records, to fit the program. Applications go to the Verification Portal from Claude Platform, Claude Platform on AWS, and Claude Models on Google Cloud (Anthropic managed). Only after Anthropic's approval can the company turn on Enterprise Frontier Safeguards (EFS), a beta offering.